**Publishing a non-npm MCP server from GitHub Actions**

A developer whose MCP server ships as something other than an npm package can still reuse the registry half of the example automation. Whatever the package type, the MCP Registry publishing steps do not change: install cosign, fetch and verify the `mcp-publisher` command-line tool, authenticate, then publish. The examples, saved as `.github/workflows/publish-mcp.yml`, simply happen to be written for an npm-based local server. The MCP Registry is currently a preview service.